A travel itinerary request to Claude should open with three things: where the trip goes, how long it lasts, and which interests matter. Those interests should be specific, naming particular experiences, neighborhoods or styles instead of generic categories. For Lisbon, that might mean Manueline and Pombaline architecture and genuine fado. The request should also carry practical details that shape the schedule, such as travel pace, group size and budget.